**Q: If a Word worksheet from the `k12-lesson-differentiation` skill needs a small fix, I'd expect Claude to patch the generated document, maybe after reading the renderer script. Is that the intended workflow?**

A: It isn't. On the Word path, the skill tells Claude never to write layout code and never to edit a generated document directly. Every change goes into `differentiation.json`, the file all four documents are made from, and is re-rendered, which the skill describes as instant. Claude is also told not to open, cat, head or grep the renderer scripts, meaning everything in `scripts/`. The skill's reasoning is that their behavior is fully specified by `rendering/docx.md`, so reading the script code adds nothing the instructions don't already state.